# Context size and cost in Claude Code

Claude Code charges by API token consumption, and token costs scale with context size: the more context Claude processes, the more tokens a session uses. Two mechanisms lower costs automatically. Prompt caching reduces the cost of repeated content such as system prompts. Auto-compaction summarizes conversation history when it approaches the auto-compact window, the threshold at which Claude Code condenses older history to free space.

The remaining controls are in the developer's hands, and they begin with measurement. `/usage` reports current token usage, and the status line can be configured to display that usage continuously. `/context` answers a different question, namely what is taking up space in the context.

Two commands then shrink the context. `/clear` starts fresh and suits a switch to unrelated work, because stale context wastes tokens on every subsequent message. In the terminal, `/clear <name>` names the session being left, and `/resume` returns to it later. `/compact` keeps the conversation going in summarized form and accepts instructions about what to preserve:

```text
/compact Focus on code samples and API usage
```

Compaction can also be customized in the CLAUDE.md file at the root of the project:

```markdown
# Compact instructions

When you are using compact, please focus on test output and code changes
```

The link between context and cost multiplies in agent teams. An agent team spawns multiple Claude Code instances, called teammates, and every instance has its own context window. Token usage therefore grows with the number of active teammates and with how long each of them runs.